**`/contact_center/regions/{regionId}/users`**

This Zoom Contact Center API path connects users with a region. A GET request lists the region's users, and a POST request assigns users to the region under the operation ID `AssignUsersToARegion`. The two calls are among the seven operations of the Regions tag in the Zoom plugin's Contact Center reference.

```
GET  /contact_center/regions/{regionId}/users
POST /contact_center/regions/{regionId}/users  AssignUsersToARegion
```